**Workspace instructions and Slack instructions in Claude Tag**

**Workspace instructions** and **Slack instructions** are found in the admin settings of Claude Tag (Claude in Slack), and both hold standing rules that span many channels. Workspace instructions apply to every channel in one workspace, and Slack instructions apply to every channel in all of Slack. An organization Owner can write them, and a Claude Tag admin can do so for a workspace.